A property showing entered on the wrong calendar day was caught by an agent that nobody had asked to look for it. The calendar belonged to Jess, who receives a morning rundown from the agent and was among the small business owners and entrepreneurs whom Anthropic let in early. Anthropic shared her account as tester feedback on Claude Duet, its app in which Claude works as a proactive agent.